How can an MCP (Model Context Protocol) server trust a client it has never encountered, without advance coordination or a registration database? One answer is to make the client's identifier an HTTPS URL hosting its metadata. That address identifies the client and anchors trust at once. It stays stable and can be audited, whereas Dynamic Client Registration (DCR) issues ephemeral IDs and leaves servers managing a database. Each server applies its own trust policy, and clients change nothing. Pre-registration, by contrast, depends on the parties coordinating. SEP-991 (created 2025-07-07, since finalized as a historical record) makes this case for Client ID Metadata Documents.